**`Organization.Users.Get` and `Organization.Users.Update` (Anthropic Go SDK)**

`client.Organization.Users.Get` in the Anthropic Go SDK takes a user ID and calls GET /v1/organizations/users/{user_id}. `client.Organization.Users.Update` takes a user ID and an `anthropic.OrganizationUserUpdateParams` body, and it calls POST /v1/organizations/users/{user_id}. Both methods work on one user of the organization and return `*anthropic.OrganizationUser` along with an error.

```go
client.Organization.Users.Get(ctx context.Context, userID string) (*anthropic.OrganizationUser, error)
client.Organization.Users.Update(ctx context.Context, userID string, body anthropic.OrganizationUserUpdateParams) (*anthropic.OrganizationUser, error)
```